**Q: People at work keep mentioning Claude "plugins." Is that compiled software I can't look inside? What's actually in one?**

A plugin in Claude bundles the skills and connectors for a role into a single package. Skills handle that role's workflows, and connectors link Claude to tools such as Salesforce or Snowflake. It isn't a black box: a plugin is a folder of plain-text instruction files, and you can read any of them to see exactly what a skill will do.

Anthropic publishes pre-built plugins for roles like Sales, Finance, Legal, and Marketing. Each comes with skills for that role's common workflows. The Sales plugin has `/call-prep` and `/forecast`, for example, while the Legal plugin has `/review-contract` and `/triage-nda`.